`withOptions` in the TypeScript `@anthropic-ai/sdk` v1 copies a Claude API client, and any credential passed to it takes the place of the credential held by the client being copied. A client built with an API key can therefore produce a token-based copy directly:

```typescript
const client = new Anthropic({ apiKey });
const tokenClient = client.withOptions({ authToken });
```

Adding `apiKey: null` next to `authToken` is no longer needed in v1.